A Java or PHP developer limiting an agent's web access writes camelCase names: `allowedDomains`, `blockedDomains`, `maxContentTokens` and `userLocation`. A C# or Go developer writes the same settings in PascalCase: `AllowedDomains`, `BlockedDomains`, `MaxContentTokens` and `UserLocation`. Either way, Claude Managed Agents (beta) expects them one time and not per request, unlike a Messages API loop. They belong on the `web_search` and `web_fetch` entries of the agent toolset's `configs` array, spelled `Configs` in C# and Go.